**Which mode Claude Code starts in before organization policy loads**

When an organization's policy has not loaded and no mode is set, a Claude Code terminal or VS Code session needs a starting mode. Version 2.1.326, dated November 16, 2026, switched that starting point from Manual mode to auto mode. The choice was not necessarily final. Manual mode applied if settings failed, no stored copy existed, and policy failed or required Manual. Once settings did load, a session that had begun in auto by default adopted the server-managed `defaultMode`.